**Grasp: private-market research inside Claude**

Grasp is a connector listed in the Claude marketplace, at claude.com/marketplace/plugins/grasp-connector. Its purpose is summed up in the listing's tagline: "Find, screen and analyse private-market opportunities". A user adds it from that page with the "Add to Claude" button and then works with Grasp's data from within Claude.

The foundation of the connector is a database. Grasp's listing calls it "the most exhaustive private-market database" and gives three figures for its size: 100m+ companies, 500k+ buyers and 500k+ deals. The listing also says that the data comes "straight from the source". These descriptions and numbers are the listing's own claims about the product.

On top of that database, the listing presents Grasp as a way to run deal research end to end, and it names five kinds of work. The first is building lists, whether of targets, of buyers or of transactions. The second is refining those lists with structured research. Analysis of financials and ownership comes third, followed by querying and exporting data tables. The last is pulling company profiles or the contacts of decision-makers.

The listing frames these activities as a single path. A user begins with a broad investment thesis and ends with final insights, without leaving Claude. Grasp adds a competitive claim about the result, saying that the connector surfaces "the opportunities no one else can".